Signing for a macOS Zoom Meeting SDK app needs an identity and a secret, and a developer collects the pair by opening Zoom Marketplace, going to the Meeting SDK app and looking under App Credentials. According to the Zoom plugin's macOS Meeting SDK reference in the knowledge-work-plugins repository, the identity goes into `ZOOM_SDK_KEY` and the secret, which is meant for server-side signing, goes into `ZOOM_SDK_SECRET`. Neither variable is optional.